**Q: If the AI's research summary looks thorough and confident, I can skip double-checking it, right?**

No. Claude Academy's AI Fluency for Small Businesses course teaches that Discernment, the skill of judging what an AI returned, is not optional in research. It tells you to flag specific claims for verification against primary sources, and it gives three examples of such claims: regulations, pricing data and deadlines.

In practice, read the summary and mark each statement of that kind, such as a rule said to apply to you, a price or a due date. Check those against the primary source before acting on them, however polished the summary reads.